**Q: Before I commit to the Claude Code Migration Kit, I'd love to see what finished artifacts look like, and some evidence that anyone has run it. Where should I look?**

Two places in the repository anthropics/code-migration-kit-with-claude-code cover this. The `examples/` directory of the Claude Code Migration Kit holds a complete example run, with a filled-in rulebook, an inventory, a diff report and parity scripts, so you can see completed versions of the artifacts that the process produces. For evidence of testing, open `RUN-NOTES.md`, which the README describes as "receipts from this kit's own test runs." The README also cites RUN-NOTES for its claim that, in testing, the catches came from the review topology.